**Q: I figured the data-context-extractor template would steer queries toward raw tables for everything. Doesn't it?**

It recommends the opposite when possible. The generated skill template of the data-context-extractor skill, in the data plugin of Anthropic's anthropics/knowledge-work-plugins repository, lists three Performance Tips under Troubleshooting. One is to prefer an aggregated table over the raw table when possible. The other two are to filter by the partition column first, which reduces the data scanned, and to use `LIMIT` while exploring large tables.

```markdown
- Filter by `[PARTITION_COLUMN]` first to reduce data scanned
- For large tables, use `LIMIT` during exploration
- Prefer `[AGGREGATED_TABLE]` over `[RAW_TABLE]` when possible
```

The bracketed names are replaced with the company's actual column and tables.